**Decision guide: does the Harness MCP Server fit a team's setup?**

A team that uses Harness and wants an AI agent to work with it can check the Harness MCP Server, a plugin in the Claude marketplace, against three questions. Each answer below rests on what the plugin's listing says.

**1. Is the work in an area that the server covers?**
The listing says that the server links AI agents to Harness for feature flags, environments, services, pull requests, code repositories, and CI/CD (continuous integration and continuous delivery). A team whose agent needs to deal with pull requests or feature flags in Harness falls within those six named areas.

**2. Is the client MCP-compatible?**
MCP is the Model Context Protocol, and an MCP-compatible client is an application that can communicate with servers built on it. Clients of this kind are the ones to which the Harness MCP Server opens Harness platform workflows. They reach those workflows by three means, which the listing describes as "consolidated tools, resources, and prompts."

**3. Which way of running it suits the team?**
A team that wants to run the server on its own machine can rely on the listed support for local usage over stdio, meaning standard input and output. A team that prefers a packaged form has a second option, since the Harness MCP Server can also be bundled as a Node-based MCPB extension.

When all three answers match, the plugin's marketplace page offers an "Add to Claude" link.